**Q: Pasting a token into my agent's system prompt so its CLI can log in feels wrong. What's the proper route in Claude Managed Agents?**

Use a vault. On June 9, 2026, Claude Managed Agents vaults added environment variable credentials, which securely inject secrets into the agent's sandbox. They were built for your case: CLIs, SDKs, and other services that authenticate through environment variables.

A related option followed on June 30, 2026. The `injection_location` setting on an environment variable credential controls whether the value is substituted, at egress, into the agent's outbound request headers, the request body, or both.